**`inference_geo: "us"` on Claude Models on Google Cloud (Anthropic managed)**

`inference_geo: "us"` is the request setting that limits inference to the US on Claude Models on Google Cloud (Anthropic managed), the Claude API run by Anthropic and reached through a Google Cloud project. The setting has to appear on each request that should run in the US. It works independently of the location setting, the value that appears after `locations/` in the base URL. That location is separate from where inference runs, so leave it at `global` even for requests that carry `inference_geo: "us"`.